**Request URL path on Claude Models on Google Cloud (Google managed)**

The path segment below appears in request URLs for Claude Models on Google Cloud (Google managed):

```
.../publishers/anthropic/models/{model}
```

Those URLs point at a host of Agent Platform, the part of Google Cloud (formerly Vertex AI) in which Google operates the Claude models. Request URLs are one of three signs of which Google Cloud service you have, next to what the Google Cloud console shows and the name of the SDK client in your code.